**Holding tools back: one must stay loaded**

An application that plans to offer its tools to Claude gradually might hold back the whole list on the first request. The Claude API can reject that with a 400 status. When deciding which tools to keep out of Claude's context until they're referred to, leave one or more declared in the ordinary way, for example a file reader that the agent uses from the start. The error in question names the setting used to hold tools back, which is `defer_loading`, set to `true` on a tool.